# Decision guide: seeing and shaping what enters a Claude Code session

These choices draw on Claude Code releases from April 1 to April 4, 2026.

**You are a subscription user and want to know where usage went.** Run `/cost`. Version 2.1.92 (April 4, 2026) gave subscription users a breakdown by model and by cache hits.

**You are on the Pro plan and come back to an idle session.** Read the footer before sending. From 2.1.92, Pro users who returned after the prompt cache had expired saw a hint with the approximate number of tokens that the next turn would send uncached.

**You maintain an MCP server whose large results get truncated.** Use the `_meta["anthropic/maxResultSizeChars"]` annotation, the tool result persistence override added in 2.1.91 (April 2, 2026). Its limit was 500K, and a database schema was the kind of result it allowed through whole.

**You want thinking summaries in interactive sessions.** Opt in. Version 2.1.89 (April 1, 2026) stopped generating them by default there, and `showThinkingSummaries: true` in settings.json restored them.

**A file has already been viewed through the Bash tool.** A second look through `Read` is not required before editing. In 2.1.89 the `Edit` tool was changed to work on files displayed with either of these commands:

```bash
cat src/app.js
sed -n '1,40p' src/app.js
```

**A formatter or linter runs after files were read.** Watch for the Bash tool's warning, also from 2.1.89. It appeared when such a command modified previously read files, and it was meant to prevent stale-edit errors.